**Q: New to Confluence search. What can I actually filter on in a query?**

Queries are written in CQL (Confluence Query Language). The API reference in the confluence plugin of Anthropic's claude-tag-plugins repository lists these fields:

- Kind and identity: `type` (`page`, `blogpost`, `comment`, `attachment`, `space` or `user`), `id`, `title`, `label`, and `text` for full-text search.
- Space: `space`, `space.key`, `space.title`, `space.type`.
- People and activity: `creator`, `contributor`, `mention`, `watcher`, `favourite`.
- Position: `parent`, `ancestor`, `container`.
- Dates: `created`, `lastmodified`.

Two more fields have narrower meanings. On attachments and comments, `content` is the ID of the containing content. The `macro` field finds pages that use a given macro. Spelling matters: the fields are `favourite` and `lastmodified`, exactly as written.